**Three build sequences from Code with Claude workshops**

Some of Anthropic's Code with Claude workshops grow an agent in ordered stages. These three sequences come from the GitHub repository anthropics/cwc-workshops.

**Sequence A: Ship Your First Managed Agent** (`ship-your-first-managed-agent/`). At the start, a Streamlit on-call dashboard shows three pages open, and its SRE Agent panel is offline. Claude Code writes `agent.py` one part at a time, while the participant makes the judgment calls. A whole room can run the workshop on one API key.

1. One agent gets a runbook Skill and custom tools.
2. The design goes multiagent, with an incident commander and an investigator thread for each page.
3. Memory stores add the team's history and the agent's own notebook.
4. File output yields a postmortem PDF for download.

**Sequence B: The Research Desk** (`research-desk/`). The goal is an SEC-filings research desk on Claude Managed Agents, behind a self-hosted Next.js console.

1. The participant wires up a bare agent and says hello to it.
2. A versioned update promotes the same agent to head of research.
3. That agent dispatches one analyst session per ticker, using a custom tool that the participant's server fulfils.

**Sequence C: Eval-Driven Agent Development** (`eval-driven-agent-development/`). A Managed Agent that generates PPTX files passes through six variants in this order: naive → visual → typography → palette → density → QA-loop. Every variant is scored against a 10-task suite by a two-layer grader, which combines programmatic `.pptx` XML metrics with LLM-as-judge (a language model doing the scoring) on rendered slides. The aim is for every prompt change to be measured.